Five days into an open safety matter, the developer behind a sports-club membership bot has run out of fixes. The flagged message won't come back through the API, and she needs some other way to see what was said.

When the Safety Cases API can't deliver a flagged message, the fallback depends on the workspace. If it has a Case bucket, look in that bucket for the message's Transcript. The Safety Case file gives the Transcript's location in `transcripts[].object_key`, so she opens the file, copies that value, and fetches the object from the bucket. If there is no Transcript, her own logs are the remaining record.

The deadline holds in both situations. A Safety Case must be responded to within its 7 days, whether the text came from a Transcript or from logs, which leaves her two days.